**A turn counter in the opening message**

"Turn 3" becomes "Turn 4", and the first user message no longer matches what was sent before. An instruction file edited on disk and re-read, a flipped feature flag, a new client or model version string, a different working directory, fresh git status, a changed account line or the current time does the same, whether it sits in that message or in `system`. The Claude API compares both against the record in each replayed `thinking` block's `signature` on models such as Claude Fable 5.1. That check is preserved thinking, and a mismatch drops the reasoning or fails the request.